An agent in Claude Managed Agents (beta) is a persisted, versioned config that exists as its own object, apart from the sessions that use it. Versioning is the reason for the separation. Each update that changes the agent produces a new version, and each version is immutable. A session pins to one version at the moment it is created, so the config it references is fixed from the start.